In Anthropic's Small Business plugin, the tax-season-organizer skill chooses its mode from keywords in the user's message and context. Estimated payment, quarterly taxes, how much to set aside, safe harbor and Q1/Q2/Q3/Q4 indicate the quarterly estimate. Terms like 1099, 1099-NEC, year-end, contractors and W-9 indicate year-end 1099 prep. When the intent is ambiguous, Claude is told to ask: "Are you looking at your estimated tax payment for this quarter, or are you preparing 1099s for your contractors — or both?"